**Q: Top of the employment-legal expansion tracker YAML: what goes there?**

The tracker template in the international-expansion skill (employment-legal plugin, Anthropic's claude-for-legal repository) opens with the work-product header, which comes from the `## Outputs` part of the plugin config and differs by user role. Six fields describing the expansion follow:

```yaml
country: [Country name]
country_slug: [lowercase-hyphenated]
kickoff_date: [ISO date]
first_hire_target: [ISO date or "TBD"]
headcount_12mo: [N]
roles: [list]
```

`country_slug` must be lowercase and hyphenated. `kickoff_date` takes an ISO date, while `first_hire_target` accepts either an ISO date or "TBD". `headcount_12mo` is the number for 12-month headcount, and `roles` lists the roles being hired. Further fields on project state and the `open_items` list come after these.